The frontend-design skill in anthropics/claude-plugins-official uses its second pass for reviewing the design plan (color, type, layout and principles) against the client's brief before building. Claude is told to work through a similar prompt to see whether it arrives somewhere similar. Any part that reads like the generic default for such a page, rather than a choice made for this brief, is to be revised, with a statement of what changed and why. Only after the plan's relative uniqueness is confirmed should code be written, following the revised plan.